A single failed check is enough to halt everything when you set two storage destinations at once. Imagine that your Amazon S3 bucket passes for Sealed Safety Data but fails the check for Transcripts and Safety Cases: Anthropic stops the entire Claude Admin API request, not only the failing half. The reverse case ends the same way. The two workspace fields, from the Enterprise Frontier Safeguards beta, are `inference_data_privacy.safeguards_storage` and `inference_data_privacy.transcripts_storage`.